**`MethodToolCallbackProvider` in a Spring AI Java MCP server**

`MethodToolCallbackProvider` is the Spring AI utility that converts a service's `@Tool` methods into actionable callbacks for a Model Context Protocol (MCP) server. In the Java weather server example, the `@SpringBootApplication` class `McpServerApplication` uses it in a bean that wraps `WeatherService`, the class holding the `@Tool` methods. This server uses MCP protocol version 2025-11-25, so clients that support only 2026-07-28 cannot connect to it.

```java
@SpringBootApplication
public class McpServerApplication {

	public static void main(String[] args) {
		SpringApplication.run(McpServerApplication.class, args);
	}

	@Bean
	public ToolCallbackProvider weatherTools(WeatherService weatherService) {
		return MethodToolCallbackProvider.builder().toolObjects(weatherService).build();
	}
}
```